**Reading the allowlist without an Admin API key in Claude Console**

A Claude Console organization does not need an Admin API key to read its IP allowlist, although such a key is accepted. An OAuth access token works if it has the `org:admin` scope. A service account key or personal key works too, but only when the account linked to it holds the admin role and the key is not limited to a workspace. These rules belong to Get IP Allowlist, the Claude API's beta endpoint `GET /v1/organizations/ip_allowlist`, which also requires `anthropic-beta: admin-ip-allowlist-2026-10-22`.